With Claude Desktop on 3P (Claude Desktop on a third-party provider), the provider determines who processes the organization's data. On Amazon Bedrock and Google Cloud, the cloud provider processes conversation data in the region or routing option the organization chooses, and the app doesn't send user data, prompts, or completions to Anthropic. Microsoft Foundry is different: Anthropic operates the Claude models there as an independent processor for Microsoft. Some models add their own data retention and data sharing requirements.